Granting Claude API access to one Idira Secure Workload Access (SWA) workload only means matching its entire SPIFFE ID, the identifier SWA assigns it. An example is `spiffe://prod.example.com/k8s-nodegroup/ns/my-namespace/sa/my-service-account`. The `*` wildcard should be left out unless some portion of that ID changes. In the Workload Identity Federation rule, the field that holds this value is `subject_prefix`.